The owner of a plumbing company suspects that part of his advertising money goes to searches that never bring in a customer. He wants to see which search phrases are costing him, look for better keywords, and then adjust what he spends.

Google Ads by Markifact, Markifact's plugin in the Claude marketplace, includes a skill called `google-ads` that works with Google Ads through Markifact. Its uses include search term and wasted spend reviews, which match his first concern, and keyword research, which matches his second. The skill is also used for Google Ads reports and account audits.

For the adjustments, `google-ads` handles changes to campaigns, ad groups, keywords, budgets and bids. Markifact's listing says that every change waits for the user's approval, so by that description the owner signs off on a new budget or bid first.